The producing account is the account whose request generated a Claude Haiku 5.5 thinking block, the content block that carries reasoning. That account can send the block back through the Messages API, and so can an account linked to it. For any other account, three things happen:

1. The API removes the block before it reaches the model.
2. The request succeeds.
3. Claude Haiku 5.5 answers without that reasoning.